**Proposed versus existing engagements in the worker-classification skill**

Anthropic's claude-for-legal repository contains an employment-legal plugin whose worker-classification skill treats a proposed engagement and an existing one as different exercises.

| | Proposed engagement | Existing engagement |
|---|---|---|
| Kind of work | Planning | Liability assessment |
| Role of the skill | Walks the applicable tests before the start | Treats the matter as out of scope |

The case for the left column is the skill's view that the costliest classification decision is "the one nobody made consciously". A team asks for "a contractor", work begins, and two years on the facts resemble employment.

For the right column, the skill lists these remediation implications:

- back pay, covering overtime and meal/rest premiums
- unpaid employer-side payroll tax
- benefits eligibility that was denied
- unemployment and workers' comp back-exposure
- state penalties, which in California means PAGA
- IRS § 530 relief analysis
- in strict-test jurisdictions with ongoing work, the exposure of letting the arrangement run another day

According to the skill, that assessment should be led by an attorney, kept privileged, tied to a remediation plan and likely paired with outside-counsel review, given the dollars and enforcement exposure involved. Its recommended next step is escalation per the configured escalation table, which for retroactive classification typically points to the general counsel (GC) plus outside employment counsel.

A user who says "proceed anyway" gets only the prospective-style analysis. The skill tells Claude to place a "SCOPE MISMATCH — OUT-OF-SCOPE USE" banner on each of its outputs in that session. The banner warns that the output is no remediation plan, leaves existing back-pay, penalty and payroll-tax exposure unscoped, and cannot replace a reclassification-risk assessment. An attorney must also say yes at the consequential-action gate before the analysis counts as reliable.